**The author of a plugin we use released a new version. Doesn't Claude for Government pick that up by itself?**

No, a plugin remains at whichever version you last uploaded until you upload another. To update it in the admin portal:

1. Go to **Settings > Config**.
2. Open the **Plugins** card.
3. Click **Add plugins**.
4. Upload the archive for the new version.

The manifest `name` in the new archive must match the existing plugin's name for the upload to replace it. From there the rollout needs no further work, because members who have the plugin get the new version automatically.